**I assume `clean_gone` force-removes whatever worktree matches a stale branch, even if it's the checkout I'm working in. Correct?**

No, the script guards against that case. For each [gone] branch (deleted on the remote, still present locally), the `clean_gone` command in the commit-commands plugin of anthropics/claude-plugins-official looks up the worktree path and tests it before removing anything:

```bash
worktree=$(git worktree list | grep "\\[$branch\\]" | awk '{print $1}')
if [ ! -z "$worktree" ] && [ "$worktree" != "$(git rev-parse --show-toplevel)" ]; then
  echo "  Removing worktree: $worktree"
  git worktree remove --force "$worktree"
fi
```

Removal happens only when a worktree was found and its path differs from the current repository's top level, as reported by `git rev-parse --show-toplevel`. You are right about the force part: worktrees that pass both checks are removed with `--force`.